**Q: GitLab webhook for Claude org plugin sync: Secret token or Signing token? Where does the token go?**

Follow the field named in the **Finish webhook setup in GitLab** dialog, which Claude shows when your GitLab access token can't create the webhook for a synced plugin marketplace on claude.ai. The two fields work differently:

* **Secret token**: paste Claude's token straight into GitLab's **Secret token** field.
* **Signing token**: first select **Generate signing token** in GitLab, then overwrite the generated value with the token from Claude.

In both cases, the value saved in GitLab is the one Claude gave you, not one GitLab generated. Claude displays that token a single time, so enter it under your project's **Settings > Webhooks** before closing the dialog. GitLab configurations for marketplace sync are in public beta.